A portfolio manager is meeting two families on the same afternoon. One household lagged its benchmark this year and is likely to bring it up; the other came out ahead. She wants her notes to put the hard conversation first for the family that needs it, without an awkward empty heading for the other.

The pre-meeting template in Anthropic's Claude for Financial Advisors plugin, used for client review prep documents, handles this in its Talking Points & Anticipated Questions section. An **Underperformance** point with an honest explanation comes first in that section, ahead of research entries and other talking points. It appears only when the portfolio trailed its benchmark, and otherwise it is omitted. The lagging household's prep therefore opens the section with the explanation, while the other household's prep has no such point.